`auto_receptionist_ivr` is the resource named in both Zoom Phone IVR scopes in the granular OAuth scopes reference of the partner-built Zoom plugin, found in the anthropics/knowledge-work-plugins repository. The endpoint "Get auto receptionist IVR" is paired with the `read` action, and "Update auto receptionist IVR" is paired with the `update` action. Each is available with an `:admin` or a `:master` suffix, giving four strings:

```
phone:read:auto_receptionist_ivr:admin
phone:read:auto_receptionist_ivr:master
phone:update:auto_receptionist_ivr:admin
phone:update:auto_receptionist_ivr:master
```